**A memory store on the return visit**

A Claude Managed Agents memory store (public beta) carries an agent's text files from one session to the next. The Claude Cookbook example of April 24, 2026, which defaults to `claude-sonnet-4-6`, showed this with a second, new session attached to the same store. The customer asked for a work bag and repeated no preferences. The agent listed the memory directory, read `preferences.md`, and recalled the earth-tone style, the under-$200 budget and the vegan-leather-only requirement before making recommendations.